Every test call from Jonas's Claude Code session to his weather-data provider comes back 401, although he copied the token correctly into a file on the proxy's machine. The file contains the bare token and nothing else.

Jonas is using a secret reference on the self-hosted Agent Proxy, where claude.ai holds only an id and the proxy reads the value from its own side. For a bearer token, the stored value is the whole header value, so it has to begin with `Bearer ` (including the space) before the token. With the token in the shell variable `TOKEN`, this command produces the right form:

```bash
printf 'Bearer %s' "$TOKEN"
```

He stores that output in place of the bare token. If a 401 persists, the other things to check are the stored value itself and the connector's **Allowed websites** field on claude.ai.